A quality assurance manager at an e-commerce company has been offered an automated code reviewer and hesitates: how does she know its approvals can be relied on? Anthropic's webinar "How Anthropic secures its agents," scheduled for January 20, 2027, frames this as earning trust in automation and recommends three practices. Pilot new reviewers in shadow mode, where they run alongside the existing process before their verdicts are relied on. Red-team them, meaning test them adversarially to find what they miss. Sample their approvals by checking a portion of what they pass. These practices fit Anthropic's starting assumption that any single layer can fail, which covers an automated reviewer too. The manager can run the reviewer in shadow mode first, red-team it, and sample its approvals.